**We really need this host on a Claude Tag credential, and we keep getting `credential_host_restricted`. How do we clear the block?**

Track down the domain entry, called a network rule in the message, that blocks the host. With the Claude Tag API (beta, for Claude Enterprise organizations):

1. List your Bundles and read the domain entries of each one.
2. Find a block entry matching the host. Entries that require approval show up as block entries too.
3. Confirm that lifting the block is safe everywhere that entry's Bundle applies.
4. Update the entry so it names only the hosts that must remain blocked. A wildcard that covers your host must be replaced.
5. Delete the entry instead if no host needs to stay blocked.

Should the API refuse the update or deletion, make the change in claude.ai.